A DPA (data processing agreement) that does not exist and one that exists but has not been read are separate problems that need separate labels. If a vendor contract points to its DPA with language like "as set forth at [URL]" or "available at [URL]", that document is part of the deal although it is out of view. Claude is instructed to record this in both the review memo and the Orient table from Step 1, never carrying on silently as though no DPA applied. The rule belongs to vendor-agreement-review in the commercial-legal plugin of anthropics/claude-for-legal.